# Rotate, revoke, or archive? Choosing an action for an MCP tunnel

An MCP tunnel on Claude Platform (research preview) carries traffic to MCP servers inside a private network. The Claude Console offers three ways to change what a tunnel accepts, and they differ sharply in their effect on traffic. All three need the organization's admin role. Someone with the developer role can look at the **MCP tunnels** page and tunnel details but cannot modify anything there.

**Rotate the token when the tunnel should keep running with a new secret.** The tunnel token is what the tunnel stack, the software you run inside your network, uses to dial in. **Rotate token** invalidates the current token and issues a new one. Established cloudflared connections are not severed, so you can redeploy with the new value and let the old connections drain.

**Revoke a certificate when you are replacing your CA.** Anthropic verifies inner TLS to your proxy against the CA certificates registered on the tunnel, and a tunnel holds up to two active ones. Register the new certificate, redeploy the proxy with the new key pair, confirm that traffic flows, and click **Revoke** on the old row.

**Archive when the tunnel itself is finished.** Selecting **Archive** from the tunnel's row menu on the MCP tunnels page makes the tunnel stop accepting connections at once, and there is no way to undo it. Archiving is therefore the wrong tool for a temporary pause or a credential change.

An archived tunnel does not vanish from the Console. Filter the MCP tunnels list by **Archived** or **All** and it still shows up, though being listed does not make it usable again.